**Nothing left over from the last call**

A developer at a logistics company, Hana, sends a long shipping manual to Claude through the Claude API and gets a good answer. She supposes that the effort Claude spent on the manual is kept somewhere, so that her next call a moment later gets a head start.

Without prompt caching, it is not kept. After Claude sends its response, it throws away all the preprocessing it did on the request: the tokenization (splitting the prompt into smaller pieces), the embeddings created for each token, and the context analysis are all discarded.

The feature Hana needs is prompt caching, which stores those results in a cache instead of discarding them. Her initial request writes to the cache, and later requests containing the same manual read from it. Cached content lasts 5 minutes by default, refreshed with each reuse.